Suppose a person pastes a short style guide into the conversation they have open now and asks an AI model for a brief draft. The text fits easily in the context window (the fixed-size workspace the model attends to), the session is the current one, and the person has provided context that matters to the task. Claude Academy's AI Capabilities and Limitations course calls this combination of conditions the capability zone of the Working Memory property.